Whether the agent's version matters decides how Go code identifies the agent for a Claude Managed Agents session. If an ID is enough, set `OfString`. If the session needs one particular version, fill in the typed field `OfBetaManagedAgentsAgent`. Both belong to `anthropic.BetaSessionNewParamsAgentUnion`. In the example, `version` holds the wanted version number.

```go
Agent: anthropic.BetaSessionNewParamsAgentUnion{
    OfBetaManagedAgentsAgent: &anthropic.BetaManagedAgentsAgentParams{
        ID:      agent.ID,
        Version: anthropic.Int(version),
    },
},
```

A project on Anthropic Go SDK 2.16.0 or an older release writes `OfBetaManagedAgentsAgents` for the typed field instead.